Seeing only what Claude edited in a single turn is possible in the diff panel that `/diff` opens in Claude Code's fullscreen rendering (v2.1.287 or later). Each turn has a label such as `T1` or `T2`, which you select with `Up` and `Down` and confirm with `Enter`, while `Current` brings back the working-tree view. These choices are available only after Claude has edited files. You reach them by clicking the `source` picker in the panel's header.